`mcp_tool_result` is the content block for the result of an MCP (Model Context Protocol) tool in a Claude API beta Messages response (`POST /v1/messages`). It has `tool_use_id`, a boolean `is_error` that defaults to false, and `content`. The `content` is a string or an array of text blocks and image blocks. An image that the tool returned has `type: "image"` and a base64 image `source`, and a `text` block takes the place of any image that is left out.

```json
{
  "type": "mcp_tool_result",
  "tool_use_id": "<tool use id>",
  "is_error": false,
  "content": "3 open tickets"
}
```